# Pre-launch checklist for a multi-worker Compliance API client

Before several workers begin calling the Claude Platform Compliance API under one parent organization, confirm each item. The shared limit is 600 requests per minute, spent jointly by every key under the parent on every `/v1/compliance/*` endpoint.

**Activity Feed pollers**

- [ ] The scheduled rate was calculated as a sum over all keys, linked organizations and concurrent workers, and that sum sits below the shared limit.
- [ ] Workers read `anthropic-ratelimit-requests-remaining` and ease off before it reaches zero.

**Delete workers**

- [ ] The plan allows for the parent organization's delete budget, which applies in addition to the shared limit. It covers `DELETE /v1/compliance/apps/projects/{project_id}` for a project in the new projects experience and `DELETE /v1/compliance/apps/chats/files/{claude_file_id}` for a file of such a project.
- [ ] A 429 from that budget, which comes with `retry-after: 1`, is read as a minimum wait. Consecutive 429s lengthen the delay exponentially.

**Transcript readers**

- [ ] The reader for local sessions (those run on users' machines) recognizes a 429 whose `error.details.error_code` is `transcript_read_server_busy`. This comes only from `GET /v1/compliance/apps/sessions/local/{session_id}/messages` and is not a rate limit.
- [ ] After that response, it pauses for the seconds in `retry-after` and repeats the request with nothing altered. The `page` value stays the same, or stays absent.
- [ ] A second or third busy response is handled the same way.
- [ ] With no `retry-after` header, the pause begins at 1 second and doubles to at most 60.
- [ ] The `request-id` header is logged, so that it can be sent to the Anthropic representative if the busy error recurs across runs.